**Bounding log growth on a tunnel host**

Logs from the tunnel and proxy containers are limited in both size and count in the reference Docker Compose deployment of Claude Platform MCP tunnels, a research preview. The size limit is `max-size: "10m"` and the count limit is `max-file: "3"`. The same containers get `stop_grace_period: 30s` for shutdown and use the `unless-stopped` restart policy. The services carrying these values are `mcp-proxy` and `cloudflared`.

```yaml
logging:
  options:
    max-size: "10m"
    max-file: "3"
```